# Worked example: reading two spend limit increase decisions

Two members of an organization ask for a higher usage credit spend limit. One request is approved and the other is denied. The Claude Compliance API activity feed records each decision as its own activity type, and this request fetches both:

```http
GET /v1/compliance/activities?activity_types[]=extra_usage_spend_limit_increase_request_approved&activity_types[]=extra_usage_spend_limit_increase_request_denied
```

**The approval.** An excerpt of the first activity looks like this:

```json
{
  "type": "extra_usage_spend_limit_increase_request_approved",
  "amount": 50000,
  "requester_user_id": "user_01HX..."
}
```

Here `amount` is the approved spend limit in minor units. If the minor unit is cents, 50000 means 500.00. The `requester_user_id` value is the tagged ID of the member who asked for the increase. The full record can also hold `spend_limit_id`, which identifies the member's spend limit that the approval created or updated, and `spend_limit_increase_request_id`, which identifies the approved request. All four fields are optional.

**The denial.** The second activity has the type `extra_usage_spend_limit_increase_request_denied`. It can carry `requester_user_id` and `spend_limit_increase_request_id`, the tagged ID of the request that was denied, and both are optional. It defines neither `amount` nor `spend_limit_id`, so code that handles both decisions must not expect those two fields on a denial.

**Comparing with the limit's own events.** The same unit applies on `extra_usage_spend_limit_created` and `extra_usage_spend_limit_updated`. Their optional `amount` is the monthly credit limit in minor units such as cents, and on the updated event it is the new limit. Both of those activities also have an optional `is_enabled` boolean, and on the created event it tells whether the limit is enabled.